**Do I still need a beta to get Claude thinking after it sees a tool result?**

Only with extended thinking, which is deprecated. In a Claude API tool loop, extended thinking always shows up before the first tool call, but it appears after a tool result only when you use a beta.

Adaptive thinking follows need instead. Ahead of the first call, Claude thinks when the request calls for it. Once a tool result comes back, Claude thinks when that result calls for it, and this holds on every model that has adaptive thinking. Neither position is guaranteed under adaptive thinking, so your code should accept responses with or without a `thinking` block at both points in the loop.